**Q: Our security team tracks everything in Defense.com. Is there any way to ask Claude about what's in there?**

Yes. The Claude marketplace lists a plugin called Defense.com Threat Analysis, which connects Claude to your Defense.com portal. Once it is connected, you can use Claude to view and query open threats, security issues and their remediation status, meaning how far along the fix for each one is. The listing summarizes its purpose as "Access your Defense.com portal to view open threats, security issues, and team workload". Among the plugin's tools are `get_biggest_risks`, `get_new_threats` and `get_threat_to_remediate_first`. It is added from its marketplace page through the "Add to Claude" link.